**Q: The science-and-society bit in the high school plans is only five minutes, so it's just an extra I can drop, isn't it?**

It is not treated as an extra. Anthropic's `k12-lesson-plan-creation` skill says the 5-minute Science-Society Connection phase in grades 9–12 is not optional enrichment. It describes the phase as part of the vision for high school science in NGSS, the skill's default science standards framework. The phase is an explicit discussion of how the day's scientific understanding connects to a real-world decision, policy or ethical question. A related non-negotiable demands that the connection be substantive: students have to reason from the science to the social or ethical implication, and merely naming a "real-world connection" does not meet the requirement.